**Q: One email, several attachments, different parts, different due dates. How does Claude for Manufacturing file that?**

As one inquiry. The plugin's `customer-inquiry-intake` skill treats a multi-attachment RFQ (request for quotation) as a single inquiry with several line items, never as several inquiries. Different parts in one package can legitimately carry different dates and quantities, so the intake form holds those values per line.

The skill also tells Claude to detect whether the new RFQ revises an earlier one. When it does, Claude links the two rather than creating a duplicate.